**Finding where the transfer starts**

Dana, a hospital scheduler, has a block of text copied from her previous AI assistant and can't find where in Claude to put it. Her Enterprise organization is among the small number of Team and Enterprise organizations still using Claude's legacy memory experience.

The feature she needs is the memory import flow, available on the web and in Claude Desktop. In the legacy experience, it opens in either of two ways:

- Go to **Settings > Your Claude** (or **Settings > Capabilities** in the older Settings layout), find the **Memory** section, and select "Start import."
- On the home screen, click "Get started" on the "Import memory to Claude" card.

Both routes lead to a text box where she can paste the results. Imports are experimental, so Claude may not always incorporate them successfully.